Step 1 of the `hiring-review` skill, from the employment-legal plugin in Anthropic's claude-for-legal repository, sets the jurisdiction for a hire by asking where the person will work rather than where headquarters is. For a remote worker, the skill says the home state or country governs. For a hybrid worker it is usually the home state, but Claude is told to check the offer letter's choice-of-law clause, which "may or may not hold up."